Getting a copy of a conversation that Claude translated on another person's phone takes a request: ask them to share it with you. They can do so because the conversation appears in their chats afterward, named for the two languages, and sharing is one of the actions available on it. This applies to live translation, a beta in Claude for Android and Claude for iOS (iPhone only) for subscribers on Pro, Max, and Ultra plans.